**Q: We often quote parts that closely resemble one we've modelled before. How does the claude-for-manufacturing plugin record that in a geometry estimate?**

That is path B in the geometry estimate contract, part of the claude-for-manufacturing plugin in Anthropic's claude-plugins-official repository. A different prior part's model is adapted and saved as a new document. `model.origin` is `adapted_from_prior`, and `base_model_ref` names the model it started from. The contract's sample notes that the prior version was read again after the run, and it asks the estimator to confirm the changed dimension while stating the prior model was untouched:

```yaml
geometry_path: B
model:
  origin: adapted_from_prior
  base_model_ref: "fusion://Fairview/parts/PN-4402-A v7 (version read again after the run: v7)"
  document_ref: "fusion://Fairview/estimates/EH-RFQ-0930_L1_PN-4402-C_R1"
questions_for_estimator:
  - "Adapted from PN-4402-A v7: flange_length 2.000 -> 2.394 in (drawing p1, view A, zone B2). Prior model untouched. Confirm."
```